**Timeline: How Claude Access Grew at Travelers**

Anthropic's customer case study "Deepening risk expertise through AI" traces the adoption of Claude at Travelers through the following stages.

**The past decade.** By the case study's account, Travelers spent these years developing an innovation skill set, which became a competitive advantage for the company. Travelers is now drawing on that hard-won know-how to deploy AI broadly and strategically across its business.

**The choice to partner.** Lefebvre, speaking for Travelers, describes the company's starting intent in the case study: "From the very beginning, we wanted to partner with leading AI organizations."

**January 2026.** Travelers gave Claude assistants to nearly 10,000 employees. This group was made up of engineers, data scientists, analysts and product owners.

**After January 2026.** Access widened beyond that group. Nearly 25,000 Travelers employees have since received Claude assistants, an expansion that the case study says has had meaningful impact.

**Headline results.** Two numbers lead the case study. One is reach: nearly 25K employees with Claude assistants. The other concerns engineering speed: a 50% reduction in time to merge code. Merging is the step in which a developer's changes are combined into a shared body of code, so the figure means that this step takes half as long at Travelers as it did before.